With AD FS, the `resource` attribute of `inferenceIdpOidc` in Claude Desktop on 3P (since version 2.7032.0) must be one of the relying-party trust's identifiers. `resource` is the access-token audience of the gateway or proxy, used only with `bearerTokenType` set to `access_token` and a provider that supports RFC 8707. The app sends a value that has no scheme as `https://<value>`, so a plain name or GUID does not match the trust. The administrator adds an `https://…` or `urn:…` identifier to the trust and enters that. Users must sign in again after `resource` changes.